**I want strangers to stop getting replies from my Claude Code Discord bot, but my approved friends should still get through. I should set the policy to `disabled`, shouldn't I?**

No, `disabled` goes much further. It drops everything, including messages from allowlisted users and from guild (server) channels. The value you want is `allowlist`:

```
/discord:access policy allowlist
```

That command sets `dmPolicy`, the Discord plugin's setting for DMs from senders who are not on the allowlist. Under `allowlist`, those messages are dropped silently, with no reply. It is intended for when everyone who needs access is already listed, or when pairing replies would attract spam. The third value, `pairing`, is the default; it answers an unknown sender with a pairing code and drops the message.